**Why can't I create an API key for my Google Cloud Claude organization?**

*I finished setup for Claude Models on Google Cloud (Anthropic managed) and opened the Claude Console to make a key, like I always do for the Claude API. I can't. Would exporting `ANTHROPIC_API_KEY` from another account work?*

It wouldn't, since this offering doesn't use API keys. The Claude Console doesn't let you create them for the Anthropic organization that setup creates. Requests authenticate with a Google OAuth 2.0 access token, which the SDK client gets from Application Default Credentials.

The SDK client for Claude Models on Google Cloud (Anthropic managed) ignores three environment variables:

* `ANTHROPIC_API_KEY`
* `ANTHROPIC_AUTH_TOKEN`
* `ANTHROPIC_BASE_URL`

To override the base URL for this client, the variable is `ANTHROPIC_GOOGLE_CLOUD_BASE_URL`.